**Changing the page size when listing external keys**

A request that lists an organization's external key configs on the Claude API returns up to 20 results per page by default. A caller who wants a different page size can ask for any number from 1 through 100. The setting that controls this is the optional `limit` query parameter of List External Keys, a beta endpoint. The call below asks for the maximum page size.

```bash
curl "https://api.anthropic.com/v1/organizations/external_keys?limit=100" \
    -H 'anthropic-version: 2026-10-21' \
    -H "Authorization: Bearer $ANTHROPIC_API_KEY"
```